**Which SSO application does a Claude user sign in through?**

The domain of a person's email address determines where they sign in. If contoso-partners.com is routed to Microsoft Entra and northwind.com to Okta, as at the fictional Northwind Traders, people on the first domain go through Entra and people on the second go through Okta. When more than one option is open to someone, that person chooses while signing in. This is how Claude's multiple identity providers beta behaves for parent organizations in centralized management, on Enterprise plans and Claude Platform.